A platform administrator, Tomasz, gets a ticket: a developer's launch script quits immediately with an error, yet the same options start fine when the work runs in the background.

The script passes `--advisor`, the Claude Code flag that sets the deprecated advisor tool (a second model that Claude consults during a task) for one session. Claude Code exits with an error at launch in four cases:

- The session's main model doesn't support the advisor.
- The requested model can't act as an advisor, as with Haiku 4.5.
- An `availableModels` allowlist excludes the requested model.
- Fable was requested and the account still requires the consent to bill Fable usage to usage credits.

A background session started with `--advisor` handles the same four cases differently: it starts without the advisor instead of exiting. Tomasz should check all four, because the background runs are working without a second model.